In the beta webhooks of Claude Managed Agents, `session.status_run_started` says that the agent started running. Its counterpart on the session's event stream has a different name, `session.status_running`. The webhook triggers at every transition of the session's status to `running`, so it is not limited to the first start. A separate webhook, `session.status_rescheduled`, reports that a transient error occurred and the session is retrying automatically.